**Does the Claude API's error text say when we'll be unblocked after hitting the tier's monthly spend cap, or do I have to work it out?**

It tells you. The HTTP 429 returned at the spend cap has an `error.message` that opens with "You have reached your API usage limits", gives the reason, and closes with the time access returns. An example:

```json
{
  "message": "You have reached your API usage limits: your organization has crossed its monthly API usage threshold, set based on your organization's API tier. You will regain access on 2026-09-01 at 00:00 UTC."
}
```

The middle part ties the threshold to your organization's API tier. The date is the first day of the next month, and requesting a higher limit can get you back sooner. This response has no `retry-after` header.